When an architecture studio wins a commission, its project management tool fires a webhook. The developer wants the handler to make the matching claude.ai project's spend show up under the commission's code, `CC-4410`, in Claude Enterprise reports, and needs to know the order of calls.

Project tags (beta, header value `ce-project-tags-2026-10-09`) are set through the Admin API in four steps. The handler starts by looking up the tag key, the reporting category, here `cost_code`. If that key takes only the values on its list and `CC-4410` isn't there yet, the handler adds it. Next it finds the project's ID, which must come from elsewhere because the project tag endpoints don't list projects. The last step sets the tag. From then on, reports count the project's usage under `CC-4410`.